The scope of Enterprise Frontier Safeguards (EFS) on an Amazon Bedrock platform is the individual Bedrock project of an eligible end customer. The platform, a company serving Claude to its own customers, attests to each customer's eligibility separately and isolates each one in their own project. Enabling EFS across the entire AWS account or AWS Organization undoes that isolation. It may also lead to 400 errors for requests that don't name a linked project, meaning one linked to an end customer's user profile.